**Q: I sign in to a work site through the browser built into Claude Desktop, and the login page wants to check the Okta Verify app on my laptop. Is there any way to let a site do that?**

Yes. Claude Desktop v4.4212.0 (2026-10-29) added a setting named "Local network access" to the built-in browser's menu. It works per site, so the choice you make belongs to that one site. The first time a site tries to use local network access, the browser asks you a question about it. The setting was added for two cases: sign-in pages that check a desktop agent, with Okta Verify as an example, and sites that talk to devices on your network.